**Q: I've administered Dremio for years, and we restrict certain rows and columns. My assumption is that an AI agent coming in through Dremio's MCP server bypasses all that and sees everything. Is that right?**

No, the Dremio Cloud listing in the Claude marketplace says the opposite. It states that agents using Dremio's Model Context Protocol (MCP) server interact with data "exactly as users do in Dremio." That means respecting fine-grained access controls, row- and column-level security (limits on which rows and columns are visible), and shared business definitions. The listing also says the server ensures that AI agents "see only what they're authorized to see." By that description, the row and column restrictions you mention are among the controls an agent respects.